A litigation support manager spends each morning checking a dozen matters by hand to see whether anything has changed. He wants to pull up what was filed, keep watch on the matters over time, and learn something from the overall picture.

The Bloomberg Law plugin for Claude lists three capabilities that match these wishes. It lets users retrieve docket details and filing information. It lets them monitor matters with two mechanisms, called alerts and tracks. It also lets them surface litigation insights. The tool names reflect the first two capabilities: BLAW__docket_get_filing relates to filings, while BLAW__docket_execute_alert_creation and BLAW__docket_execute_track_creation relate to creating alerts and tracks. All of this comes from connecting Claude to Bloomberg Law MCP.